Moving through a long list of organization invites in the Claude API is done by naming an object and asking for the page next to it. The object's ID serves as the cursor. To get the results that directly follow the object, send its ID to `GET /v1/organizations/invites` (List Invites) as `after_id`. For the results that directly precede it, the ID goes in `before_id` instead.